# Reading a Claude API status code

The HTTP status on a failed Claude API call narrows down where to look, and several frequent mistakes map to one code each.

A 404 often points at the `model` field. A mistyped model ID gets a not-found response, and the remedy is a valid ID such as `claude-opus-5-6`.

A 400 usually points at the request body. One structural rule catches many first attempts: the `messages` array must open with a `user` message, and an array that begins with `assistant` is rejected.

Some 400s have nothing to do with the body. Claude Fable 5, 5.1 and 5.2, Claude Mythos 5, 5.1 and 5.2, and Claude Opus 5.6 (unless the organization is authorized) carry a data retention requirement. An organization configured for zero data retention (ZDR), or for retention shorter than 30 days, gets a 400 on every request to these models, however correct the payload is. Editing parameters achieves nothing in that case. The developer either picks a model without the requirement, for example `claude-opus-5-5`, or chooses to turn retention on.

A 401 concerns the credential. Placing the API key directly in code is a known route to this error, by way of a leaked key, and an environment variable is the right home for it.

Finally, 429 and 5xx responses get special treatment from the Anthropic SDKs, which retry them without extra code. An application that needs different retry behavior sets `max_retries`.